**Q: Where does all my harness code go in Anthropic's single agent loop design?**

Anthropic's October 2026 guidance on folding subagents into the main loop sorts it by purpose. A code step that rewrites the plan from a catalog of rules is no longer needed, because the model decides each step. Ordering and domain procedure move into skills, which the agent loads fully only when needed. Hard limits (validation, approval gates) and anything that comes up mid-conversation, such as memory lookup, move into the tools. Code still has two jobs. It can load anything cheap and almost always relevant, such as an entity resolution step, and it can handle mechanical parts inside tools the loop calls: payload construction, stream parsing, and resuming a clarification.